**Getting `total_tokens` out of the analytics result in Python**

*I called the Claude Platform usage endpoint from the Python SDK, grouped by workspace, and now I'm staring at the return value. Must I unwrap something before reading it?*

No unwrapping is required. The value returned by the Usage and Cost Analytics API method, which sits under `client.beta`, goes straight into a `for` loop:

```python
rows = client.beta.organization.analytics.usage.list(
    starting_at="2026-09-01T00:00:00Z",
    ending_at="2026-09-08T00:00:00Z",
    time_bucket_width="1d",
    workspace_ids=["wrkspc_01JwQvzr7rXLA5AGx3HKfFUJ"],
    group_by=["workspace_id"],
)

for row in rows:
    print(f"{row.starting_at} {row.group.workspace_id}: {row.usage.total_tokens}")
```

Note where each value lives. The start time is directly on the row as `row.starting_at`, the workspace ID is nested as `row.group.workspace_id`, and the token total is nested as `row.usage.total_tokens`.